**Decision Guide: Does Claude Cowork Fit Your Work?**

Claude Cowork is a version of Claude that runs tasks across a user's files and work apps. The questions below follow the audience and benefits that Anthropic's Claude Cowork product guide describes.

**Is your day spent moving information between systems?** That is how the guide defines its audience. It names analysts, PMs, operators, researchers, marketers and recruiters, and it includes anyone else whose work fits the description.

**Do you skip or postpone context-gathering?** The guide says Claude tackles the context-gathering and tedious work that users would usually skip or push off, which gives them hours back in their week.

**Do you decide based on whatever happens to be open?** According to the guide, Claude Cowork grounds decisions in everything relevant and does not limit them to the three tabs a person happened to have open.

**Do you have recurring chores with no dedicated tool?** Weekly updates, meeting prep, catch-ups and triage are the guide's examples of recurring work that never quite justifies its own tool. It claims Claude Cowork shortens the distance between needing to do a task and having it done, especially for work of this kind.

**What does reading the guide provide?** Readers who finish it are promised a working understanding of Claude Cowork, six workflows they can try the same day, and pointers for going deeper.